# Worked example: related companies and employees under the Claude for Legal CLA

This hypothetical applies the Claude for Legal Individual Contributor License Agreement v2.2, a Contributor License Agreement (CLA) made with Anthropic, PBC, to a group of companies.

**Setup.** Firm A owns the copyright in some original work and makes the agreement with Anthropic. Firm B owns 50% of Firm A's outstanding shares. Firm A has a contract that gives it the power to direct the management of Firm C.

**Who is "You"?** The agreement defines "You" as the copyright owner, or the legal entity authorized by the copyright owner, that is making the agreement. Firm A fits. For legal entities, the contributing entity and all entities that control it, are controlled by it, or are under common control with it count as a single Contributor.

**Applying "control."** Firm B controls Firm A because ownership of fifty percent (50%) or more of the outstanding shares is sufficient. Firm A controls Firm C because control also means the direct or indirect power to cause an entity's direction or management, whether by contract or otherwise. A third test, beneficial ownership of the entity, is not needed here. The three firms are one Contributor.

**A variation.** Suppose that an employee of Firm A signs instead, and Firm A has rights to intellectual property that includes the employee's Contributions. Section 4 has the employee represent legal entitlement to grant the license, and also represent that Firm A gave permission to contribute on its behalf, waived such rights for Contributions to Anthropic, or executed a separate Corporate CLA with Anthropic.

**Time span.** In either case the terms cover present and future Contributions. In return, Anthropic shall not use them contrary to the public benefit or inconsistently with its bylaws in effect at the time of the Contribution.